**Case study: profiling a long-running Claude agent that uses compaction**

A team ran a research agent on the Claude API with thinking active and with compaction, a step the server performs during a request. They had access to usage and cost reports and also kept their own `response.usage` log.

**Correcting the log.** Their dashboard read only the top-level `usage` counts. Requests that run a server-side step such as compaction list that step's tokens under `usage.iterations`, so the team changed the per-request total to a sum over the iterations.

**Isolating thinking.** They wanted to know how much output spend was thinking before considering a lower effort level. Their responses carried `usage.output_tokens_details.thinking_tokens`, which meters that spend directly, and they added it as a column.

**Sizing the levers.** A lever's ceiling comes from two inputs: the workload's own spend components, measured or estimated, and the measured expectations Anthropic publishes on its Cost Optimization page. Per-model figures change with each model release, so the team fetched a current copy of the page instead of reusing remembered numbers. Had the fetch failed, any ceiling that depended on a per-model figure would have been carried as a relative bucket such as "medium".

**Choosing the unit.** Because usage and cost reports backed the profile, each ceiling appeared as a dollar range labeled `measured`. That unit belongs to report-backed profiles only; the team's application log would have supported a percentage of the bill and no more.

The effort ceiling stayed a range for another reason as well: its quality cost was unknown until the eval ran.